**Q: Counting new channels by checking for a `201` from Set Up Slack Channel. The counter stays at zero. Why?**

Set Up Slack Channel in the Claude Tag API (beta, Claude Enterprise organizations only) answers `200` for a new setup and also `200` for a channel that was already set up, so the status code can't drive that counter. The request requires Slack's own workspace and channel IDs. On a channel that already has a record, it returns the channel, applies whichever settings you send, and leaves the rest unchanged. To count new setups, look the channel up first with List Slack Channels, filtered by `slack_workspace_id` and `slack_channel_id`. One item means that it's already set up.